Afternoon meetings keep failing to book at the architecture firm where Sofia handles internal tools. Staff ask Claude for a room at 2 p.m., and Claude passes the hour 2 to `book_room`, a tool on the firm's MCP server (the program that gives Claude its tools) that expects 14. Sofia's first idea is to train everyone to say "14:00".

Staff don't need to change anything, because this is a failure Claude can fix itself. In that case, the MCP tool's error message should say how to correct the call:

```plaintext
Rooms can't be booked at 2 a.m. Use a 24-hour clock, such as 14 for 2 p.m.
```

The first sentence shows how the tool read the value. The second gives the expected format with an example, which is what Claude needs to call `book_room` again with 14. In version 2 of the MCP Python SDK, Sofia sends it with `raise ToolError(...)`.